**Q: A reviewer on anthropic-sdk-ruby told me my fix "missed the twins." What did they mean?**

Much logic in the Anthropic Ruby SDK exists more than once. There are GA and beta twins, such as `resources/messages.rb` and `resources/beta/messages.rb`. Some entry points come in fours: `create`, `stream`, `stream_raw` and `count_tokens`. The platform clients each derive their own base URL and attach per-attempt auth, and Bedrock and Vertex also rewrite the request in `adapt_request`. A fix usually needs applying to every copy. The repository's CLAUDE.md recalls a streaming-header fix that landed in the generated `stream_raw` and missed the hand-written `stream` beside it. It prefers a shared piece, such as `Helpers::Messages` or `AWSAuth`, over parallel copies.